For data lake, analytics, and ETL (extract, transform, load) workflows built with S3 Tables, AWS Glue, and Athena, the Claude plugin marketplace has an entry whose short summary describes exactly that combination of tasks and services. The plugin is called AWS Data Analytics, and its marketplace page is found at claude.com/marketplace/plugins/aws-data-analytics.